The `.pkg` format of Claude Desktop for macOS is the standard macOS installer package, and it carries Anthropic's recommendation for enterprise deployment. Administrators on Team or Enterprise plans upload this file to their MDM (mobile device management) solution when rolling the app out to target machines. The other available format, `.dmg`, is a drag-and-drop installation and is not the one marked as recommended for enterprise.